A ceramics teacher named Owen wants to design a clay-cutting jig with Claude during his train ride, using an older iPad, and he wonders whether his setup will work.

The feature he needs is Claude 3D Builds, the artifact type in which Claude makes 3D models of physical objects. It is in beta, and it is available on the Pro, Max, and Ultra plans, so Owen first checks that he is on one of those. Next comes the device. 3D Builds runs best on the web or in Claude Desktop, and it also works in Claude for iOS and Claude for Android. On an iPhone, an iPad, or in Safari, version 26.2 or later of iOS or Safari is required. If his iPad is below that version, he can update it or switch to Claude Desktop at home.